Type `internal` on a workspace's `safeguards_storage` field, set through the Admin API, takes that workspace out of Enterprise Frontier Safeguards (EFS, in beta). After the change takes effect, newly produced Sealed Safety Data is sent to Anthropic-managed storage, except when the workspace returns to Legacy Zero Data Retention (Legacy ZDR). When `transcripts_storage` is `internal` as well, so that both fields carry that type, the customer-owned bucket gets no further Transcripts or Safety Case files from the workspace.